**Reading the Connection failed result after Verify**

**Connection failed** appears in the Claude Console when the check on a customer-managed encryption key (CMEK) did not pass. That check is shared: **Verify** in the Claude Console runs it, **Add** on claude.ai runs it, and so does the Admin API's validate call. The reasons it fails depend on where the key lives, so look at the causes specific to AWS KMS, Google Cloud KMS, or Azure Key Vault.